The current Claude tokenizer, introduced with Claude Opus 4.7, determines how much text a given token count holds. On it, 1M tokens is roughly 555k words or 2.5M Unicode characters. Claude models that came before this tokenizer fit about 750k words into 1M tokens, so an equal token count covers fewer words on the current tokenizer.